**Q: Our primary endpoint is a mean drop in blood pressure. What should I have ready when the clinical-trial-protocol skill gets to sample size?**

A mean change counts as a continuous endpoint, and for those, Step 4 of the skill in Anthropic's anthropics/healthcare repository has Claude ask for three inputs. The first is the expected effect size, meaning the mean difference between groups. The second is the expected standard deviation. The third is the study design, superiority or non-inferiority. For effect size and standard deviation, Claude is told to present values from similar trials, which you can confirm or replace. The skill's sample prompt illustrates this with "5 mmHg reduction expected" and "Standard deviation typically 15 mmHg".